**I'm new to enterprise development. Why does Augment Code put so much weight on "context" instead of just having a model write code?**

Enterprise codebases can hold millions of interdependent lines, and every change can have far-reaching impacts. Igor Ostrovsky, CTO and co-founder at Augment Code, said in Anthropic's case study on the company: “You can’t write a line of code without understanding that context.” Augment's response was to pair models with knowledge of the specific organization's code. In Ostrovsky's words, “We built an AI system that combines large language models with deep knowledge of an organization’s code, enabling developers to write, document, debug, and maintain software more efficiently.” Claude on Google Cloud is one of the models that Augment uses.